**Q: We run Claude Code on Vertex AI, and a teammate says there's now a Google sign-in. Does it just reuse my gcloud login?**

No, it takes the place of your gcloud login. Claude Code 2.1.340 added Google sign-in to the `/login` command, and that sign-in is used instead of your own gcloud credentials. It comes with two conditions on the organization: it must use Vertex AI, and it must be managed in Anthropic's Enterprise Admin Console. If your company fits both descriptions, the Google option in `/login` is the one your teammate means.